Wei's media analytics company uses Claude through a Google Cloud project, and he signs in with `gcloud`. He has been asked to rename an encryption key record and is unsure which address and credential apply in that setup.

On Google Cloud (Anthropic managed), the Claude API's beta Update External Key endpoint is reached through `claude.googleapis.com`, with the project in the path and a bearer token from application default credentials:

```bash
curl https://claude.googleapis.com/v1/projects/$ANTHROPIC_GOOGLE_CLOUD_PROJECT/locations/global/claudeOrganization/invoke/v1/organizations/external_keys/$EXTERNAL_KEY_ID \
    -H 'Content-Type: application/json' \
    -H 'anthropic-version: 2026-10-21' \
    -H "Authorization: Bearer $(gcloud auth application-default print-access-token)" \
    -d '{}'
```

The request partially updates an external key config, the organization's CMEK record, so Wei swaps `{}` for `{"display_name": "prod-us-key"}` and the other fields stay the same. Renaming is always allowed. If the key is a Google Cloud key, its provider and `key_name` cannot be changed at all.